**What is and is not cached when Claude Code consults a second model**

Each time Claude consults a second model in Claude Code, that model works through the entire transcript from scratch, and nothing from an earlier consultation is reused. The main model fares better. Its cached prefix survives when the feature is enabled or disabled partway through a session, which is not true of switching models, and the advice it received becomes cached transcript content on subsequent turns. This caching behavior belongs to the deprecated advisor tool, toggled with `/advisor`.